**Do I need to enumerate every check in a code review Skill?** *My rule list keeps growing, and each pull request still raises something new.*

No. Code review is a high-freedom task for an Agent Skill, meaning text-based instructions that leave the route to Claude. Decisions depend on context and heuristics guide the approach, so it resembles an open field with no hazards, where many paths lead to success. General direction is what belongs in `SKILL.md`:

```markdown
## Code review process

1. Analyze the code structure and organization
2. Check for potential bugs or edge cases
3. Suggest improvements for readability and maintainability
4. Verify adherence to project conventions
```

Those four lines set the goals, and Claude finds the best route through each particular review.